**Finding out who invested in a portfolio company**

To learn who invested in a particular portfolio company, or to run a co-investor analysis, a user of the Carta Investors plugin for Claude can get an interactive report. It is built from SPA and cap table data in Carta, and a reader can click to drill down into the portfolio. The skill that generates this co-investor report is called `carta-co-investors`.